**How do I tell the update call which external key I mean?**

*Does the key ID go in the body, a header, or the URL?*

It goes in the URL. The Claude API's Update External Key endpoint has exactly one path parameter, `external_key_id`, a string that holds the ID of the External Key and can be up to 2048 characters long. The request line is `POST /v1/organizations/external_keys/{external_key_id}`, with an ID such as `ekey_01SDCCSbTxrXDpWc1phhtcfK` in place of the placeholder. The endpoint also accepts an optional `anthropic-version` header, a string such as `2026-10-21`. The JSON body is for the fields you want to change.